The `sandbox` setting in Claude Code handles what permission rules cannot. Denying the WebFetch tool blocks only that tool, and a shell command could still reach the network. Inside the sandbox, a shell command that Claude runs has no direct route out, and each connection is checked against the hosts in `sandbox.network.allowedDomains`.

```json
{
  "sandbox": {
    "enabled": true,
    "network": {
      "allowedDomains": ["git.internal.example.com", "registry.npmjs.org"]
    }
  }
}
```

By itself, that list only skips the approval prompt for its hosts. Refusing all other hosts takes `allowManagedDomainsOnly` in managed settings.